**Q: For hands-off searches, doesn't `/claude-api latency-optimize` just do its work on a feature branch like most tools I've used?**

It doesn't use a new branch. While you're away, the claude-api skill's latency workflow leaves your application's files as they were. It makes a copy of the project in a temporary directory that the session can already write to, then builds and times each change in that copy.

What you get back is a set of patch files. Every change arrives that way, and the timing code is included, so the measurement harness isn't left in your project either. Running unattended doesn't loosen the other approvals: commits and branch switches need asking, and billed Claude API runs need a yes or a budget you named.